Buried in a school-timetable generator is a line that searches an error's message text for the word "rate" to decide whether to try Claude again. Any change in wording would break the check.

The Claude API Java SDK reports failures as typed exceptions, meaning classes that a `catch` clause can match directly. They live in `com.anthropic.errors` and include `RateLimitException`, `NotFoundException` and `AnthropicServiceException`, among others. Here `draftTimetable`, `queueForLater`, `flagMissing` and `report` are the app's own methods:

```java
import com.anthropic.errors.AnthropicServiceException;
import com.anthropic.errors.NotFoundException;
import com.anthropic.errors.RateLimitException;

try {
    draftTimetable();
} catch (RateLimitException e) {
    queueForLater();
} catch (NotFoundException e) {
    flagMissing(e);
} catch (AnthropicServiceException e) {
    report(e);
}
```

With these imports in place, the string search is deleted, and each kind of failure reaches its own branch by class.